**Q: We already export invoices to a spreadsheet. Why connect Claude Cowork to our matter system at all?**

Coverage is the reason. A review built on a spreadsheet includes only the matters and invoices that made it into that spreadsheet. When Claude pulls data directly from the matter system through the iManage or NetDocuments connector, the outside counsel review covers every matter and every invoice. To have Claude work this way, add the connector and open your prompt with a line such as:

```
Pull the billing and matter data for this firm from the connected matter system.
```